**Q: I believe a skill from data-context-extractor points to separate files for detailed table docs. Is that right, and which files?**

That's right. The template of the data-context-extractor skill, in the data plugin of Anthropic's anthropics/knowledge-work-plugins repository, has a Knowledge Base Navigation section that directs the reader to reference files for detailed table documentation. It is a table with the columns Domain, Reference File and Use For.

Each domain gets one file, shown in the template as `references/[domain1].md` and `references/[domain2].md`, with a brief description of what to use it for. Two more rows already have their names filled in: `references/entities.md` covers entity definitions and relationships, and `references/metrics.md` covers KPI calculations and formulas.